Scoring a generated 7th grade ELA lesson plan takes two rubric files: `shared.csv`, applied first, and `ela.csv`, layered on after it. The same pattern holds for other subjects, with `math.csv`, `science.csv` or `social_studies.csv` taking the second place. The shared file carries criteria common to every lesson, and each subject file extends that set. All five files sit in `k12-lesson-plan-creation/rubrics/` within the evals of the anthropics/k12-teacher-skills repository.